In-house legal teams that need to learn which regulations, approvals and risk areas attach to a planned product feature, marketing campaign, business initiative or other proposed action can get that review from a skill in Anthropic's Legal Productivity Plugin. The plugin was built mainly for Cowork, though Claude Code can run it too. The skill that performs the review is `/compliance-check`, and its definition sits in the anthropics/knowledge-work-plugins repository on GitHub at `legal/skills/compliance-check/SKILL.md`.